**With Claude's Files API, I assumed uploads and downloads each had their own rate limit, so my cleanup script couldn't interfere with uploads. True?**

That assumption is mistaken. The Files API has one per-organization rate limit, and upload, list, retrieve, download, and delete operations all share it. A cleanup script that lists and deletes many files uses the same allowance as your uploads and downloads, so pace the script with that in mind.

The separation that does exist is between the Files API and the Messages API. Files API requests are limited independently of the Messages API rate limits on requests, input tokens, and output tokens per minute.